# Worked example: programmatic access for an MCP tunnel with Google Cloud identities

Ingrid, an organization admin whose role can also manage federation rules, wants agents to reach a logistics MCP server in her company's private network. Her organization has access to MCP tunnels on Claude Platform, which are in research preview. Her tunnel stack, the software that runs inside the network, will present tokens from Google Cloud.

She chooses programmatic access, which rests on Workload Identity Federation: the stack uses its identity provider to mint short-lived API tokens. Google Cloud is one such provider, alongside a Kubernetes cluster, AWS IAM, and GitHub Actions.

1. Her organization has no OIDC issuer for Google Cloud, so she registers one on the **Issuers** tab at `platform.claude.com/keys/workload-identity`.
2. She opens `platform.claude.com/workspaces/default/resources/mcp-tunnels` and selects the target workspace in the sidebar picker.
3. She clicks **New tunnel** and fills in the mandatory name, `logistics`.
4. Turning on **Set up programmatic access** reveals the **Federation rule** picker. No existing rule has the `workspace:manage_tunnels` scope, so she clicks **Create federation rule** and makes one inline.
5. She confirms that the rule's service account has been added to the tunnel's workspace.
6. She clicks **Create tunnel**, and the Console provisions the tunnel and shows its detail page.

To record the rule's `fdrl_...` ID, Ingrid leaves the detail page for the **Rules** tab of the Workload identity page, since the rule is an org-level object that the tunnel does not store.

Nothing is connected at this point. Connectivity begins after her stack dials in with the tunnel token and a CA certificate is registered, and with programmatic access the stack fetches the token and registers the CA automatically.